Platform support alone does not settle whether recent reasoning survives a summary of older turns; the model has to be listed for that platform too. Claude in Amazon Bedrock (`bedrock-mantle`) illustrates this. It offers the capability, alongside Microsoft Foundry, Google Cloud Vertex AI, Claude Platform on AWS and the Claude API, yet Claude Mythos 5.1, Claude Mythos 5.2 and Claude Fable 5.2 are not listed for Amazon Bedrock and should be considered unavailable there. The capability is the append-only form of on-demand compaction, part of the beta `compact-2026-09-04`.